**Keeping standard versions off a Linux device with offline Claude Desktop**

Standard versions of Claude Desktop are blocked on a Linux device that runs the offline package for third-party (3P) deployments. The mechanism is an apt pin, which the offline package writes itself. Two administrator actions need care. Adding your own pin on `claude-desktop` can override the package's pin and its block. Repackaging the offline `.deb` should leave the `+offline` marker in the version string.